**Prebuilt environment workers**

An environment worker is the process that serves a self-hosted sandbox's queue in Claude Managed Agents (beta), running tool calls on your infrastructure. Prebuilt workers ship with the `ant` CLI and with three SDKs: Python, TypeScript, and Go. Separately, sandbox providers publish platform guides of their own for self-hosted sandboxes. Cloudflare, Daytona, and Modal are examples of such providers.